**How do I send a beta header when listing or retrieving models now? The parameter seems to have vanished after upgrading.**

In the Claude SDKs for API version `2026-10-21`, the regular (non-beta) Models methods have lost their `betas` parameter. That includes the `Betas` form in C# and Go and `.addBeta()` in Java. The same methods exist under the beta namespace, and those are the ones that accept beta headers:

- Python, TypeScript, and Ruby: `client.beta.models`
- C# and Go: `client.Beta.Models`
- Java: `client.beta().models()`
- PHP: `$client->beta->models`

A Python call, for example, moves from `client.models.list(betas=[beta])` to `client.beta.models.list(betas=[beta])`, where `beta` is the beta name you want to send. Expect `BetaModelInfo` results in place of `ModelInfo`.